Between September 1 and October 7, 2027 fall the tentative "not sooner than" retirement dates of five Claude models that Anthropic fully supports and recommends (Active status). On Anthropic-operated platforms such as the Claude API, September 1 is the date for both `claude-fable-5-1` and `claude-mythos-5-1`. September 22 goes with `claude-opus-5-5`, September 28 with `claude-sonnet-5-5`, and October 7 with `claude-haiku-5-5`. On partner-operated platforms, a model's status and dates may not match these.